**Which beta value a Claude API endpoint needs**

Requests to some Claude API endpoints must always name a specific beta in the `anthropic-beta` header. Calls to `/v1/memory_stores` or its sub-resources need `agent-memory-2026-07-22`. The MCP tunnels endpoint, `/v1/tunnels`, calls for `mcp-tunnels-2026-06-22`. For the Claude Managed Agents endpoints `/v1/sessions`, `/v1/environments` and `/v1/agents`, the required value is `managed-agents-2026-04-01`. These values are the endpoint-specific beta headers.